Consider a Windows member of the closed Claude Science desktop app whose data directory sits outside the default data folder, `%USERPROFILE%\.claude-science\`. A purge on version 0.1.72 or earlier deletes that data directory with no confirmation prompt and leaves the default folder. Version 0.1.73 or later does the opposite, sparing the outside directory and deleting the default data folder with all its contents. The command with this version-dependent behavior is:

```
claude-science uninstall --purge
```